`is_a?(Anthropic::MessageParam)` cannot identify typed messages in v2 of the Claude API Ruby SDK (API version `2026-10-21`): it answers `false`. The constant is now a union of `UserMessageParam`, `AssistantMessageParam`, and `SystemMessageParam`. A filter built on `is_a?` should switch to `grep`:

```ruby
# Before
messages.select { _1.is_a?(Anthropic::MessageParam) }

# After
messages.grep(Anthropic::MessageParam)
```

A `when Anthropic::MessageParam` branch is unaffected and matches as it did earlier.